**How saved organization credentials reach your proxy**

Credentials that you save in your organization's settings are stored by Anthropic, while Claude Code's self-hosted Agent Proxy runs in your own network. Secrets and tokens from those credentials can travel from Anthropic to the proxy. They arrive in Anthropic's answer to a check, which is the request description the proxy submits before it forwards a session's request.